A high school librarian keeps hearing colleagues treat chatbot answers as always reliable, and she wants to be able to explain both what skilled AI use looks like and where these tools go wrong. She is taking AI Fluency for pK–12 Educators on Claude Academy and is deciding what to review before its final Course Quiz. Two of the topics that the quiz revisits match her concern directly: what AI Fluency means, and where generative AI falls short. Going back over those two ideas before starting the 8-question quiz prepares her for that part of it. The quiz also covers the 4Ds in school scenarios and protecting student data when using AI tools.